**Our Bedrock account has used Claude since well before August 2026. Are we grandfathered out of the preserved-thinking 400?**

No exemption is promised. That 400 comes from the prefix check, which fails when the conversation before a replayed `thinking` block has changed. With `prefix_mismatch_behavior` unset, a request might or might not get it on any model except Claude Opus 5.6, Claude Sonnet 5.6, Claude Fable 5.2, Claude Mythos 5.2 and Claude Mythos 5.1. For models outside that list on Bedrock and Vertex, the 400 applies to accounts and projects that first used Claude there on or after August 31, 2026. Earlier ones, like yours, might or might not get it. Fix the edits, or set the field explicitly.